The Campfire ERP integration for Claude, listed in the Claude marketplace, includes three tools named for financial statements: `balance_sheet`, `cash_flow_statement`, and `income_statement`. They are the last three of the 12 tools on the listing and the only ones whose names lack the `get_` prefix seen in tools such as `get_accounts` and `get_vendors`. ERP stands for enterprise resource planning.